**Order of steps for a machine-to-machine MCP connection**

The token comes first and the connection second when an automated client reaches a Model Context Protocol (MCP) server. The client asks the authorization server for an access token through the client credentials grant, and only then connects. HTTP requests to the MCP server carry the token in this header:

```
Authorization: Bearer <access_token>
```

Both steps are required of clients that use MCP's OAuth Client Credentials extension.